The `read` fallback in Claude Managed Agents (beta) recovers output files when filtering the Files API list by `scope_id` is unavailable, either because the SDK is older or because the endpoint returns an error. The application sends another `user.message` asking the agent to `read` every file under `/mnt/session/outputs/` and return the contents, and the bodies stream back as `agent.message` text. It handles text files only and spends output tokens, so it serves to unblock a workflow and should not be the primary path.